Last month a bakery chain put its pre-order chatbot under the company's own encryption key. Today a developer spun up a second Claude Platform workspace for a shift-notes summarizer and assumed the earlier setup covers it too, since both belong to one organization.

It doesn't. A customer-managed key (CMEK), held in the organization's own key management service, is attached workspace by workspace. For the new workspace, an Organization Admin repeats the steps:

1. Open the Data retention page in the Claude Console (https://platform.claude.com/data-controls/retention) and select the workspace at the top.
2. Select the key under **Encryption key** and save.

The admin does this before the summarizer serves traffic, because a key can take up to a day to take effect on a workspace that already does. The selection deserves a second look, as an attached key can't be detached or swapped.